"Can edit" is the Claude Design access level that lets a person change a shared design directly and add notes on the canvas. It carries one more ability for editors who belong to your organization: they can send a comment to Claude as a request. You assign this level through the Share control, where the other choices are "Can view" and "Can comment".